Browsing the web, reading files, executing code and issuing commands are all things Claude can do securely as an autonomous agent when it has a fully managed environment to work in. Built-in prompt caching, compaction and further performance optimizations come with the harness that runs it. Anthropic provides this combination of harness and infrastructure as Claude Managed Agents, a beta product.